encoder.py earned part of its stress-test score through its coverage of the run's inventory. In run1-toml, the first dogfood of Anthropic's code-migration-kit-with-claude-code (a migration of toml 0.10.2 to TypeScript), this file exercised 10 of the 20 inventory rows. Both of the decisions classed as UNKNOWN were among the rows it touched, according to the rationale in selection.md.